`Base64ImageSource` carries image data inline in a request made with the Anthropic C# SDK. It has a `Data` property for the base64 string and a `MediaType` property for the format, which is `MediaType.ImagePng` for a PNG. The string comes from reading the local file's bytes and encoding them, and the resulting object becomes the `Source` of an `ImageBlockParam` sent to Claude.

```csharp
string imageData = Convert.ToBase64String(File.ReadAllBytes("chart.png"));

var image = new ImageBlockParam
{
    Source = new Base64ImageSource { Data = imageData, MediaType = MediaType.ImagePng },
};
```